The `shared/src/schemas/` directory holds the Zod schemas that the Canopy build plan treats as the canonical type definitions. Canopy is the JIRA-like app specified in Anthropic's archived repository riv2025-long-horizon-coding-agent-demo. The plan's issue entity points to `issue.ts`, its sprint entity to `sprint.ts`, its board entity to `board.ts` and its comment entity to `comment.ts`. Four enums are kept in `common.ts` instead: `IssueType`, `Priority`, `SprintStatus` and `StatusCategory`.